**Sent a Claude Code session link to a contractor and they can't open it. What should I check first?**

Start with visibility and sign-in. A shared Claude Code session link won't open in any of these three situations:

* The session's visibility is **Private**.
* The recipient isn't signed in to claude.ai.
* The link is a **Team** link and the recipient is outside your organization.

For a contractor, the third is worth a close look. Enterprise and Team plans offer **Private** and **Team** visibility, so someone who isn't a member of your claude.ai organization can't open a **Team** link. Max, Ultra, and Pro plans offer **Private** and **Public**, and a **Public** link still requires the recipient to be signed in to claude.ai.